**Q: Since updating Claude Code, every time I run a command with `!` Claude comments on the output. It used to stay quiet. What changed, and can I get the old behavior back?**

The change came in Claude Code 2.1.186. Since then, `!` bash commands trigger Claude to respond to their output automatically, where previously the output was only added as context. To keep the previous context-only behavior, put this in settings.json:

```json
"respondToBashCommands": false
```

Bash mode, the mode you enter with `!`, gained another feature shortly afterward: Claude Code 2.1.193 added live file path autocomplete to it.